Marta runs a small landscaping business and spends most of her day on job sites with dirt on her hands. She wants Claude to draft a quote email for a client who asked about replanting a front garden, but tapping out three paragraphs on her phone keyboard is slow. Her usual workaround is to wait until evening and type the request at her desk.

Dictation on the Claude mobile apps suits this situation. It lets a person speak a prompt to Claude instead of typing it. Marta can say aloud what the client wants, which plants she plans to use and the tone the email should take. The app converts her spoken words to text, and that text becomes her prompt to Claude. She can ask for the draft while still standing in the garden.